`metrics` is the key in `.claude/hillclimb/<flow>/_state.json` where an eval from the `/claude-api build-eval` workflow declares its metric ids and labels; `<flow>` stands for the part of the Claude app being evaluated. The report uses this declaration to know which columns to draw. Each metric's `label` should be 14 characters or fewer, because the full viewer's legend has limited width and truncates with an ellipsis. Qualifiers, units and definitions are written in `metrics.md`.